**Which licensing agreements were skipped?**

An independent record label sends its licensing agreements to an agent that reads them in parallel. A few are decades-old scans that may be unreadable. The developer wants the remaining results delivered anyway, together with a list of what to check by hand.

In Claude Managed Agents (beta), the parallel job is a workflow run: a program the agent writes, which the server runs in the background across many agents. The failure policy can be stated in the system prompt of the agent that starts the run:

```text
One agent failing must not fail the run. If an agent fails to read a contract, list that contract as not covered. When the run ends, tell me which contracts weren't covered.
```

The wording asks for three things: keep going, record the gap, and report it at the end. Runs require `multiagent.type` set to `"multiagent_20261001"`, a type unavailable on Amazon Bedrock.